The billing basis is the accounting method behind a cost figure, and a Claude cost search should state it for every model × effort cell. An eval harness's cost ledger may count cache reads and writes differently from Claude API billing, which uses exact token counts from the cache breakpoints. The same run can therefore show materially different costs under the two accountings. Check how the ledger prices cache reads and writes before quoting any absolute cost.